Pattern 5, "Dependency Selection", is an example Claude Code slash command in the interactive-commands reference of the plugin-dev plugin's command-development skill (GitHub repository anthropics/claude-plugins-official). It uses AskUserQuestion, a tool that presents questions with options, and sets `multiSelect: true` so the user can pick any combination of libraries. For every library chosen, the command adds it to package.json dependencies, generates sample configuration, creates usage examples and updates documentation.

```markdown
---
description: Select dependencies with multi-select
allowed-tools: AskUserQuestion
---

Question: "Which libraries does your project need?"
Header: "Dependencies"
multiSelect: true
Options:
  - React (UI framework)
  - Express (Web server)
  - TypeORM (Database ORM)
  - Jest (Testing framework)
  - Axios (HTTP client)
```